A curriculum developer reviewing add-ons for her department wants to know, by exact name, what actions Claude could call on a teacher's shared boards. She is looking at the Padlet connector, which links a user's Padlet account to Claude.

Its tools include several whose names begin with create or add: `create_padlet`, `create_posts`, `create_post_connection`, `add_comment_to_post`, and `create_padlet_arcade_activity`. A padlet is one of Padlet's collaborative boards, and connections between posts are drawn on Freeform boards. Another tool is `get_current_user_info`.

Three of the deletion tools matter for her review: `delete_comment`, `delete_automations`, and `delete_custom_fields`. Deleting comments, automations, or custom fields is irreversible, and those operations are annotated as destructive so the assistant confirms with the user before proceeding.